**I've been hunting for a way to turn on Claude's web search when I create a `LanguageModelSession`. One chat screen needs search and another needs code execution. What am I missing?**

The setting lives on the model. In the Claude for Foundation Models Swift package (beta), `serverTools` is a parameter of `ClaudeLanguageModel`, because `LanguageModelSession` is Apple's type. Server tools are the ones that run on Anthropic's infrastructure: web search, web fetch and code execution.

To give conversations different sets, build several `ClaudeLanguageModel` instances and pass each session the one it needs:

```swift
let searchModel = ClaudeLanguageModel(
  name: .sonnet5, auth: auth, serverTools: [.webSearch(maxUses: 5)]
)
let codeModel = ClaudeLanguageModel(
  name: .sonnet5, auth: auth, serverTools: [.codeExecution]
)
```